Before handing over three campaigns' worth of data, Kenji, an account manager at an ad agency, wants to know what kind of spreadsheet Claude could give him to show a client.

Claude Academy's campaign analysis example offers a concrete picture. Asked to analyze Q3 data and create a dashboard, Claude built an Excel performance dashboard with three parts. The Campaign Overview showed ROI (return on investment), CPA (cost per acquisition) and conversion rate for each campaign, with conditional formatting that highlighted the top and bottom performers. The Channel Analysis broke performance down by channel and added cross-channel attribution insights. The Budget Optimization Model laid out reallocation recommendations with their projected impact. Kenji can upload his own campaign data and ask Claude for an Excel dashboard, naming those three parts in his request.